`flow.json` is a deliverable of the `sim_finalize` prompt in the Clinical Trial Forecast skill (anthropics/life-sciences repository). It describes the simulation architecture as an ordered list, typically 8-14 stages:

```
{"stages": [...]}
```

Each stage has an `id`, a `label` of at most 4 words, a `sublabel` of at most 10 words, a `category` ("input", "transform", "trial", "analysis" or "output"), a plain-language `description` of 2-4 sentences, `math_detail` with the exact equations or sampling rule in LaTeX-style text, `params_used` listing parameter ids, and a `code_ref` naming functions in `simulate.py`.